**When one conversation cannot coordinate enough agents**

Some jobs, such as checking many independent claims in a report, call for more agents than Claude can manage from inside one conversation. Claude Code handles these by moving the coordination into code: Claude authors a script in JavaScript that lays out the plan, then passes it to a tool named Workflow. Execution happens in the background in that tool's runtime, replacing turn-by-turn orchestration. This feature is called a dynamic workflow, and it needs Claude Code CLI v2.1.154 or newer.